**Designing our conversations table. Is storing a template ID enough to reproduce the system prompt on each request?**

Store the rendered output itself. On Claude API models with preserved thinking (Claude Fable 5.2, Opus 5.5+ and Sonnet 5.5+ among them), each thinking block's signature records the top-level `system` prompt, and the API requires later requests to match it. A template ID yields whatever the current code would render, which can differ after a deploy, a template update, a restart or a new client version. A mismatch loses the reasoning after the edit point or fails the request. Render the prompt once when the conversation starts, save those bytes alongside the conversation, and send the same bytes on every later request. Changes go out as appended messages.